Facebook Ads Optimizer - Automations.app is a plugin listed in the Claude marketplace for work on Facebook and Instagram advertising. According to its listing, it audits Facebook and Instagram ads, checks the Meta Pixel and the Conversions API, drafts ad creative, and plans improvements to Meta Ads on a read-only basis. The plugin is made up of 10 skills, and the listing describes all of them as instruction-only.